**Memo to a New Teammate: Where the "Are You Sure?" Prompt Goes**

Welcome aboard. Your first ticket is the Python cleanup agent, which uses Claude to delete stale build artifacts and should ask a person before each deletion. Here is the background you need.

Our custom-tool agents on the Claude Messages API normally use the SDK tool runner, the beta helper that runs the call-tool-and-reply loop for us. It is the default unless an agent needs human-in-the-loop approval, custom logging, conditional execution, or async tools. Your ticket hits the first exception, and the recommended answer for approval is a manual agentic loop that we write ourselves.

If you would rather keep the runner, put the check inside the tool's run function and return a refusal as the result. This pattern works in every SDK:

```python
@beta_tool
def delete_artifact(path: str) -> str:
    """Delete a build artifact. Call this when the user asks to remove one."""
    if not ask_operator(path):  # our own prompt helper
        return "user declined"
    return remove_artifact(path)  # our own delete helper
```

You may come across a third technique called a take-over. There, code in the loop inspects the tool call in the yielded message, then sends the assistant message and a `tool_result` for every call itself, with a limit on the number of turns. Only some SDKs let that deny a call. In Python the function still runs after a take-over, so the artifact would be deleted despite the operator's refusal. C# behaves the same way, and Go has no take-over at all. For runner agents in those three languages, the gate lives inside the function.